**Two first sessions compared: Maria's ledger and Dev's CRM**

Anthropic's knowledge-work-plugins repository on GitHub holds example first-session transcripts and pass criteria for smb-onboard, the setup skill of the Small Business plugin, in `small-business/skills/smb-onboard/reference/examples/happy-path.md`. The owners in them are made up. Two of the cases are the happy path and Branch B.

| | Happy path | Branch B |
|---|---|---|
| Owner | Maria, hardware store | Dev, two-person freelance design studio |
| Main headache | Cash flow | Customer follow-up |
| What Claude names | Bookkeeping | A CRM and the inbox |
| Tool the owner names | Xero | Pipedrive |
| Connector | Connected in about 3 minutes | No Cowork connector exists |

Both sessions open the same way. Claude asks about day-to-day headaches first and only afterwards turns to tools. The happy-path criteria spell out the rule: name the category, ask what the owner uses, and never propose a vendor. Branch B follows the same pattern, since Claude speaks of the functions it needs ("a CRM and your inbox") and leaves the platform for Dev to name.

The sessions part ways once the tool is known. Maria's Xero connects directly. Dev's Pipedrive has no connector, so Claude lays out two routes. One is a connection through Zapier, about ten minutes of setup, after which lead scoring and drafted follow-ups work from inside Pipedrive. The other is a CSV export of leads that Dev supplies whenever a call list is wanted.

Dev takes the CSV route for now. Claude accepts that, notes that saying "connect Pipedrive" will bring the connection back up later, and proceeds to email so that it can surface customer threads awaiting a reply and draft responses.